Suppose your server must react when an agent in Claude Managed Agents (beta) is waiting for input. The webhook carries only a type and an ID, so the handler parses the body, checks the type, and retrieves the session. It acknowledges with any status in the `2xx` range; redirecting with a `3xx` gets the endpoint disabled immediately, and other failed responses lead to retries. With the Python SDK, where `event` is the parsed payload and `client` is `anthropic.Anthropic()`, the branch tests `event.data.type`:

```python
if event.data.type == "session.status_idled":
    session = client.beta.sessions.retrieve(event.data.id)
```